**Tools and hooks in the Claude Agent SDK (Python)**

A tool in the Claude Agent SDK for Python is something the model chooses to call in the middle of a turn. It appears in the model's tool list and gives the agent a capability it needs. A hook is a callback that the SDK fires automatically on a lifecycle event, such as a user submitting a prompt or a tool being about to run. Hooks are invisible to the model and are used for guardrails, context injection, logging and blocking.